Diego's research tool keeps two pages open at once, a news article and a data table. A call to read text arrives with nothing saying which page it means, and he has to decide where it should run.

The Claude Messages API settles this for browser tools such as `scroll`, `scroll_to` and `get_page_text`. Each accepts an optional `tab_id`, a string or null that names the tab to act on. When `tab_id` is omitted, the action defaults to the active tab. An empty `get_page_text` input therefore reads whichever tab is active:

```json
{}
```

To read the data table while the article is the active tab, the input names the table's tab. The identifier here is only an example value:

```json
{ "tab_id": "table_tab" }
```